Getting an XO Medtech contact into the organization's connected CRM involves approving that contact's outreach email in XO Medtech and sending over the contact, their company and the email itself. The user confirms every step along the way. The XO Medtech plugin for Claude carries out this work with the skill called `push-approved-to-crm`.